**Q: My understanding is that the agent in the computer-use-best-practices quickstart can only do one click or keystroke per model turn. Am I right about that?**

No. The computer-use-best-practices quickstart in anthropics/claude-quickstarts provides two batch tools, `computer_batch` and `browser_batch`, which let the model chain predictable actions in one turn. The README says batching can meaningfully reduce latency and cost, with a condition: the benefit applies to workloads where the model can confidently plan several steps ahead. The demo also nudges the model toward batching. After a lone single-action call, it appends a reminder named `BATCH_REMINDER`.